To judge whether a feature works when Claude is called through Google Cloud, first identify who operates the service. Code built on `AnthropicVertex` talks to Google-operated Vertex AI, which has its own endpoints, request format and feature set. Requests sent to `claude.googleapis.com` follow Claude API behavior, except where a platform exception is documented, and are not bound by Vertex AI's limits. That second offering is Claude Models on Google Cloud (Anthropic managed), whose SDK client names contain `GoogleCloud` (`googlecloud` in Go).